An online auction house wants a higher Claude request cap for the bidding assistant it runs during a 7 p.m. sale. In rehearsal, the script's read-back showed the old number, and traffic stayed throttled for a while.

Both effects are expected when a workspace limit is changed through the Claude Rate Limits API. A list request made right after the update may not show the change yet. The response to `POST /v1/organizations/workspaces/{workspace_id}/rate_limits/{rate_limit_id}` does include it, so the script should confirm the new value from that response.

Enforcement has its own delay. Changes take effect within about an hour, and until then the workspace's requests are limited by the previous values. For a 7 p.m. sale, the update belongs well before 6 p.m. It needs Admin API credentials, and setting workspace rate limits isn't available on Claude Platform on AWS.